**The IDC Business Value Solution Brief for Claude Code: Scope and Method**

Anthropic sponsored a study by IDC, the IDC Business Value Solution Brief for Claude Code, to better understand what the coding agent does for enterprise customers. Anthropic shared findings from it on December 3, 2026, in an article titled "Understanding the business value of Claude Code." The study examined how four U.S. organizations use Claude Code across the software development life cycle (SDLC), and it estimated impact in three areas: developer time savings, software delivery speed, and code modernization.

IDC interviewed engineering leaders at companies in financial services, manufacturing, healthcare, and professional services. The interviews covered how each company uses Claude Code, where in the SDLC it sees the most value, and how the tool is affecting the future of its teams' work. They took place in Q1 and early Q2 of 2026, when most of the organizations were only months into broad production use.

Across the four enterprises, IDC found a shared set of demands. They were under sustained pressure to ship software faster, to modernize aging systems, and to do more with the engineers they already had. Each one took the capacity that Claude Code freed and put it toward work such as backlog, technical debt, modernization, and experimentation.

The intended readers are technology, engineering, and finance leaders. The brief was written for those who are deciding where agentic coding fits in their organization and what they should measure as they adopt it.